`mcp__ide__getDiagnostics` and `mcp__ide__executeCode` are the only two tools of the Claude Code VS Code extension's `ide` MCP server that the model can see. The Claude Code CLI filters out the others before the tool list reaches Claude. `mcp__ide__getDiagnostics` is read-only and returns language-server diagnostics, meaning the errors and warnings in VS Code's Problems panel, optionally scoped to one file. `mcp__ide__executeCode` is not read-only: it runs Python code in the active Jupyter notebook's kernel, and the user confirms each run.